Who decides when an agent thinks if the developer changes nothing? On Claude Managed Agents, the model does. Thinking is enabled, and its use at any given moment is left to the model's choice. This behavior is the platform's default for thinking, and it is the setting Anthropic kept when running its internal defect-search benchmark on Claude Managed Agents.